Employees at a marketing agency build their own Claude add-ons, and a developer writing a code-review helper wants their files. The admin settings in claude.ai don't show everything, so she has been asking colleagues to send copies.

The Plugins API for Claude Enterprise organizations can download the files of plugins in members' personal marketplaces, the plugin containers that individual members own. Any one of three scopes allows it: `read:plugins`, `read:org_audit` or `read:compliance_org_data` (the last while the Compliance API is on). The access includes files that claude.ai's admin settings do not show. The call is `GET /v1/organizations/plugins/{plugin_id}/versions/{version}/content`.

Whoever holds a key with one of these scopes has that reach, even if the key was issued only for listing plugins. The Compliance API Activity Feed can record these downloads, but a record is not guaranteed, so the feed cannot be treated as a complete download history.